**Async `SessionStart` output before Claude Code v2.1.295**

An async `SessionStart` hook is a command hook with `"async": true` that Claude Code runs in the background on the `SessionStart` event. Before v2.1.295, Claude Code added the same text from such a hook to the conversation again on every resume. From v2.1.295, Claude Code skips `additionalContext` and `systemMessage` text that matches what Claude last received from the hook, unless a synchronous `SessionStart` hook has added other text since. Delivery still happens after a change, a compaction or `/clear`.